When a task ends in a slide deck or a set of handouts, the quality of the first draft depends on whether the model both builds the files well and checks its own output. Greater completeness and correctness on that first pass is what Claude Opus 5.5 offers: it is stronger at creating and reviewing its own document and slide output, which is one reason it suits a Claude Cowork job like adapting a textbook page to several reading levels.